**How do I log a content block type that my C# SDK version doesn't know?**

Call `block.Type.Raw()`. It returns the string even when the SDK has no enum member for it.

In v13 of the Anthropic C# SDK, `Type` on a union class (one that holds one of several variants, such as `ContentBlock` or `RawMessageStreamEvent`) is an `ApiEnum<string, T>`. `T` is a new enum with a member per variant, like `ContentBlockType`. In v12 the property was a `JsonElement`.

```csharp
// v12
if (block.Type.GetString() == "tool_use") { }

// v13
if (block.Type.Value() == ContentBlockType.ToolUse) { }
```

Unions distinguished by `Name` or `Command`, such as `BetaMemoryTool20250818Command.Command`, changed the same way. Variant classes did not: `TextBlock.Type` remains a `JsonElement`.